**Q: When migrating a harness for preserved thinking, should I ship the production mismatch setting first, or bundle it with the fixes?**

Neither. Make it a separate change and ship it last. On Claude API models with preserved thinking, such as Claude Mythos 5.2 or Claude Haiku 5.5, `prefix_mismatch_behavior` (`"error"` or `"drop_block"`) governs what happens when earlier content was edited and thinking blocks stop matching. Fix the causes first, one diff each, and replay your test slice, a set of captured conversations, after each one. Apply the production setting only once that slice shows zero new dropped thinking blocks for every cause you fixed, and get explicit approval for that final diff.